Someone on a logistics firm's planning team has been drafting a custom instruction for every audience: one wording for drivers, another for shareholders, a third for clients. Keeping the versions aligned takes longer than the analysis itself.

One instruction is enough in the parallelization example of the Claude Cookbook notebook "Basic workflows" (December 19, 2024). Parallelization processes independent inputs as concurrent LLM calls. The example's shared prompt reads:

```text
Analyze how market changes will impact this stakeholder group.
Provide specific impacts and recommended actions.
Format with clear sections and priorities.
```

This prompt is applied unchanged to Customers, Employees, Investors and Suppliers. It names no group and says only "this stakeholder group". The notebook's Python helper `parallel()` builds each request as `f"{prompt}\nInput: {x}"`, where `x` is one group's description, so only the input varies. The planner can keep a single instruction and move audience details into the input list. The notebook's code is a sample, not production code.